**Q: I administer our Claude Code setup. My understanding is that `hipaa-default` lets our own hooks through but refuses a hook when it can't tell who owns it. Is that correct?**

A: Yes. The `hipaa-default` mod, which serves organizations under HIPAA, lets the organization's own code pass, as `next.origin.isOrganizations` tells it. A settings hook known as the organization's is one such case. When a hook's owner could not be told, the mod refuses it like a person's or a repository's hook. Passing the mod does not clear every block, however: a connector that the organization blocked still refuses the organization's calls at its gateway.